When the synthesize-research skill in Anthropic's product-management plugin finds that research reveals distinct user segments, it describes each one under the heading User Segments / Personas. A segment's entry gives its name and description, its key characteristics and behaviors, and its unique needs and pain points. A size estimate is added if data is available.